**No separate request for advice, search and commands**

Running a bash command, looking something up on the web and getting a stronger model's plan can all happen in the same turn of a Claude Messages API executor model. The plan may also influence the executor's next tool choice. In Python, define the entries and place them together:

```python
run_bash = {
    "name": "run_bash",
    "description": "Run a bash command",
    "input_schema": {
        "type": "object",
        "properties": {"command": {"type": "string"}},
    },
}
web_search = {"type": "web_search_20250305", "name": "web_search", "max_uses": 5}
advisor = {"type": "advisor_20260301", "name": "advisor", "model": "claude-opus-5-6"}
tools = [web_search, advisor, run_bash]
```

The `advisor` entry is the beta advisor tool.